**Q: We just ran a webinar and I have a transcript and slides sitting around. Is there a Claude walkthrough for turning that into marketing content?**

Yes. Claude Academy has a use case called "Repurpose content across channels," listed as a 10-minute Marketing task for Claude Cowork. It starts from a single webinar and produces three kinds of output: a blog post, a LinkedIn thread, and short social posts, each written in your brand's voice. The steps are to optionally add the Marketing plugin, connect tools such as HubSpot, give Claude access to a folder holding the transcript and slides, and run one prompt. The walkthrough also covers saving the work as a reusable skill and running it on a schedule.